**The `citations` array on a text block**

`citations`, an optional field on Claude Messages API text blocks, accepts five citation types. All of them include `cited_text`.

- `char_location`: `start_char_index`, `end_char_index`
- `page_location`: `start_page_number` (minimum 1), `end_page_number`
- `content_block_location`: `start_block_index`, `end_block_index`
- `web_search_result_location`: `encrypted_index`, `title`, `url`
- `search_result_location`: `search_result_index`, `source`, `title`, `start_block_index`, `end_block_index`

The `char_location`, `page_location` and `content_block_location` types additionally have `document_index` and `document_title`.